Dropping the tool runner doesn't change where the check on Claude's `navigate` calls is configured. Anthropic's hand-written loop for the beta browser toolset sets it once, at the moment the driver (the object operating the browser) is created, and the request itself lists only the driver in `tools`. In the TypeScript SDK the line is:

```typescript
const browser = new MyBrowser(backend, { urlPolicy });
```

`MyBrowser` is the example driver class. The option is named `urlPolicy` there, and the Python SDK passes it as `url_policy=url_policy`.